**Who resends what when a threaded async turn goes wrong**

Responsibility for resending is split when an SDK manages a Claude Messages API message thread (beta, `message-threads-2026-08-12`) for you. If the conversation gets replayed into a new thread, async tool results, both running results for unfinished calls and late results that follow, go out as you originally sent them. A call that fails before any response starts is different, and an API error counts as such a failure. The messages passed to that call are dropped, so hold on to them and pass them again. The component that behaves this way is the SDK's thread helper.